**Q: I don't want the SDK to continue long responses for me. How do I resume a cut-off Claude response by hand?**

Use Resumable Messages, a beta feature of the Claude API that lets one assistant turn span several requests. Manual resuming has two parts. First, send a request that turns the feature on, with the `resumption-2026-10-08` beta header and `"resumption": {"type": "enabled"}`. Second, whenever a response comes back paused with a resumption token, send that token in a follow-up request along with the complete blocks so far. Claude continues from the point where it stopped. A follow-up request can itself pause and return a fresh token, so keep returning each paused response's token until the turn ends. This loop replaces the SDK's automatic resuming, which in Python is `BetaAutoResumeMiddleware`.